Felipe supports a research lab whose Claude setup reads datasets from S3 using temporary AWS credentials. One morning the calls fail with `InvalidClientTokenId`. He remembers a colleague's signature error from last month and starts hunting for a gateway that alters headers.

He is chasing a different failure. On a Claude Tag custom connector with the **AWS SigV4** credential type, a dropped or expired session token makes AWS reject the request with a token error such as `InvalidClientTokenId`. It doesn't produce `SignatureDoesNotMatch`, which means that the request AWS received differs from the one signed by Agent Proxy, the component that signs outbound requests.

The fix for a token error is to rotate all three fields: access key ID, secret access key and session token. Temporary AWS STS credentials expire on their own schedule, so Felipe should move to long-lived credentials from a dedicated IAM user if he can.